**I'd love to hand Claude Code a long job and get my terminal back right away. Would `claude -p --bg "..."` do it?**

Drop the `-p`, because `--bg` can't be combined with `-p` or `--print`. On its own, the flag does what you're after:

```bash
claude --bg "investigate the flaky test"
```

`--bg` (long form `--background`) starts the session as a background agent and returns immediately. It prints the session ID and the management commands, so you know how to get back to the work. With that ID you can, for example, run `claude logs 7c5dcf5d` to see recent output or `claude stop 7c5dcf5d` to stop the session. Before starting, Claude Code checks workspace trust for the directory.